Restricting Claude's built-in spreadsheet to specific groups is possible on Enterprise plans through custom roles, but only after the feature, Claude Sheets (beta), has been turned on. The switch sits under Templates in Organization settings > Artifacts, where Owners and Primary Owners on Team and Enterprise plans control it, and it requires Artifacts to be on for the organization too. Organization settings > Capabilities is another place where an admin on those plans can turn Sheets off.